HubSpot, Amplitude, Ahrefs, Similarweb and Supermetrics are MCP servers (integrations with outside tools) used by Anthropic's Marketing plugin. HubSpot pulls campaign data, manages contacts and tracks marketing automation. Amplitude pulls product analytics and user behavior data for performance reporting. Ahrefs handles SEO keyword research, backlink analysis and site audits. Similarweb provides competitive traffic analysis and market benchmarking. Supermetrics pulls marketing data from multiple platforms for analytics and reporting.